**Q: Am I right that Claude for Manufacturing still suggests suppliers without our approved list, just with a warning on each?**

Yes. Without approved suppliers, `supplier-quote-request` builds its candidate list from ERP vendors only and flags every one as not confirmed approved. If standards and clauses are also missing, it lists the clauses found on the part record and flags the set as unverified.

Other skills in the plugin degrade in a similar way. Without a capability profile, the bid/no-bid from `customer-inquiry-intake` becomes a constraint-free recommendation and must say so. Without approved normalizations, `data-consolidate`, `morning-plant-pulse` and `daily-production-report` propose every fix again, and every affected figure is provisional.